The document intake list in the Claude for Manufacturing plugin's `onboarding` skill begins with two groups. "Production and maintenance data" asks for an MES (manufacturing execution system) or production export, maintenance history or a work-order dump from the CMMS (maintenance management system), an asset or equipment register, and a historian or sensor export if the plant has one. "Quality" asks for a recent NCR (nonconformance report), a recent 8D or corrective action report, inspection records or FAI (first article inspection) reports, and a quality manual or an ISO / AS9100 / IATF certificate.